A small business owner who gets a published HTML page, such as a dashboard or a call sheet, from a skill in Anthropic's small-business plugin should not also receive a downloadable .html file with the same content. Publishing the artifact is the only delivery of that page. The plugin's `artifact-style.md` puts this first in its "What not to do" list, under the instruction "Do not deliver the page twice", and sums it up as "One page, one deliverable."